**I've run my Etsy shop for years and I refuse to drop below a certain margin. Rather than testing percentages one by one, can Claude work out the deepest discount a listing can stand?**

That job belongs to `find-discount-limit`, a skill in the Sale & Profit Check for Etsy plugin listed in the Claude marketplace. You choose the profit or margin you want to keep, and the skill finds the biggest discount the Etsy listing can take while still holding it. It is designed for three kinds of seller questions: how much they can discount, what the lowest price they can accept is, and where break-even sits for a sale.